Rampify, an SEO and AI search visibility plugin listed in the Claude marketplace, measures results in three ways. The first is performance data from Google Search Console. The second is conversions by goal, which come with a condition: they use Rampify's tracking script. The third is campaign tracked links.